Paused sessions in Claude Managed Agents (beta) wait indefinitely for an answer to the tool call that needs approval. An unattended session therefore needs a client that answers paused calls or interrupts the session. Review each call before allowing it: a client that allows everything without showing it to a person amounts to the `always_allow` policy. Sessions with async tools behave differently in one respect, because a call that waits for approval there does not stop the agent's other work.